**I'm writing a switch over the status of a Managed Agents deployment in the Claude API. How many values must it handle?**

Two. The type `BetaManagedAgentsDeploymentStatus` describes a deployment's lifecycle status in the beta Deployments API, and it is defined like this:

```
BetaManagedAgentsDeploymentStatus = "active" or "paused"
```

A deployment is therefore reported as either `"active"` or `"paused"`. Although the API has an Archive Deployment endpoint, no archived value appears in this type. In the `"paused"` branch of your switch you can also rely on a paused reason, `BetaManagedAgentsDeploymentPausedReason`, because it is non-null exactly when `status` is `paused`.